Per-user monthly spend limits are a Claude Platform feature with narrow availability. Only the Claude Code workspace supports them. That is the workspace Anthropic creates automatically when a member first signs in to Claude Code with a Claude Console account. The default workspace and the additional workspaces that an organization creates do not support a monthly spend limit for an individual user.